**Q: What does the finished marketing-monday page look like, top to bottom?**

The brief from the marketing-monday skill in Anthropic's Small Business plugin is one page with five parts, in this order:

1. **Headline** gives the one thing that matters this week, in a sentence.
2. **How growth performed** gives the numbers, each with its comparison.
3. **What customers said** presents themes with verbatim quotes.
4. **What changed around you** covers competitor moves, observed and dated.
5. **Do these three things this week** lists exactly three actions, ranked by size of impact.

The skill requires these parts to form one merged page, not three input sections handed over intact.